`npm run sentry-login` obtains the Sentry credential for the Sentry autofix quickstart in anthropics/claude-quickstarts. It prints a URL, where the user approves the organization and leaves only **Inspect Issues & Events** and **Seer** checked. The script then stores an `mcp_oauth` credential in the Claude Managed Agents vault, probes it, and prints a `credential: validation status` line. On a remote machine the browser's redirect to `localhost:8976` fails to load, and the user completes the login by pasting that final URL back into the terminal.